A puzzle publisher generates crossword clues with Claude Sonnet 5.5. Last month the developer turned down how hard the model works to save money, and editors now reject more clues. His instinct is to jump to a bigger model.

The setting he changed is effort, a per-request tradeoff between cost and intelligence on the Claude Platform. Three cases cover the decision:

1. Cost is too high and quality is fine: try lower effort on the current model.
2. Quality isn't good enough and effort was lowered: restore it.
3. Quality isn't good enough and effort wasn't lowered: try the next tier up at its default effort.

The publisher is in the second case, so effort goes back up first. If the clues still fall short after that, the tier above Claude Sonnet 5.5 is Claude Opus 5.5, run at its default effort.